In a `tool_use` block's `input`, the value `sha256:<hash>:<path>` is a placeholder for a long text argument that Claude sent to a connector through a file, which happens in some organizations. Compliance API remote session transcripts (Claude Enterprise only) end the tool result with one text entry per reference. An entry can be missing, for example when the call was denied, the user stopped Claude while it was running, the text was edited before sending, or the session ran on a self-hosted runner pool. File uploads and attachments use this kind of reference but get no entry.